# Decision guide: when an Inference hooks file frame has no labels to compare

With file checks (beta) in Inference hooks for Claude Enterprise, your AI security server gets a file frame for each covered upload and answers allow or deny. The field `file.sensitivity_labels.type` reports the result of Anthropic's read of Microsoft Purview sensitivity labels. Three of its four values give you no label list, and each needs a decision.

## `unreadable`

The format supports a label, yet Anthropic couldn't read one.

- **Deny** and you block old Office files that have no label. You also block encrypted newer Office files and PDFs that need a password or key when they have no readable label, along with files unreadable for other reasons, such as damage.
- **Allow** and you leave a bypass, since a person can trigger this answer, for example by encrypting the file.

Denial is not a complete ban on encryption. A PDF that opens without a password normally comes back as `found`, and an encrypted ZIP file normally comes back as `not_applicable`.

## `not_applicable`

Anthropic reads no labels from this kind of file. Images and text files are examples. Someone can produce the answer on purpose, such as by zipping a labeled file. Base your verdict on the other fields in the frame, and on the content if **Send file content** delivers it.

## `not_checked`

Either no read took place or it never completed. Label reads belong to the beta, and whenever Anthropic pauses them, files able to hold a label return this value.

- **Deny** and harmless files are sometimes refused, because reads can be skipped, run slowly, or fail.
- **Allow** and labeled files pass on any skipped or failed read, including during a pause. A file can also be crafted so that the read fails.